**Did conversations as a whole get better?**

Showing overall improvement after repairing history edits in a Claude API harness takes a like-for-like replay. On preserved-thinking models such as Claude Mythos 5.2, use the identical set of conversations and look at what fraction still break and at which turn the first break falls. The reference point is the last state that was kept. Hold this replay until `prefix_diff.py` prints none of the original edits for the request pair at the first break, since any leftover edit pins the drop count. The tool for this final measurement is the probe.